`requires` and `minNodeVersion` are the fields of an ecosystem test `project.json` in the Anthropic TypeScript SDK repository that can cause a project to be skipped. `requires` lists binaries that must be on `PATH`, with a value such as:

```json
["deno"]
```

If one of them is missing, the project is skipped, unless it was named on the command line. `minNodeVersion` is optional, and a project that sets it is skipped on older Node versions.